# How to give a Claude project access to your GitHub repositories

Projects in Claude Code are in public beta on Pro, Max, Ultra, Team, and Enterprise plans. A project is one ongoing conversation in which Claude starts a thread for each task you hand it. Before a project can use your repositories, GitHub access has to be set up in three steps.

**1. Connect your GitHub account to Claude.** If you have never used claude.ai/code, your first visit walks you through the connection.

**2. Install the Claude GitHub App.** Go to github.com/apps/claude, install the app, and grant it the repositories the project will use. For a repository that belongs to a GitHub organization, only an organization owner can finish the install. When someone who isn't an owner tries, GitHub sends the owner an install request, and the repository stays unusable in the project until the owner approves it.

**3. Authorize SSO where it is enforced.** For a GitHub organization that enforces SAML SSO (single sign-on), sign in to that organization with SSO on GitHub, then reconnect GitHub to Claude. Its private repositories stay out of the **New project** dialog and **Project settings > Environment** until both are done.

Most of this work is not repeated for each project. The account connection is made once. The app is installed once per repository, or once for an entire GitHub organization if you give it all repositories. You return to these steps in two cases: when you add a repository the Claude GitHub App doesn't cover yet, and when you add one from a GitHub organization that enforces SSO.